**If I overrule the supplier that claude-for-manufacturing suggested, I assume the record still shows what it had recommended. Right?**

Yes. The selection record in the claude-for-manufacturing plugin, written by the `supplier-quote-request` skill when a buyer picks a bid, keeps the skill's recommendation in a required list called `recommended_bid_refs`. Next to it sits a required boolean, `follows_recommendation`. The contract keeps the recommended bids on the record so that a decision against the recommendation stays visible. When the skill recommended nothing, `recommended_bid_refs` is an empty list. In the contract's worked example the buyer agreed with the skill, so the two fields read:

```yaml
recommended_bid_refs: [SRC-2026-10-14-PN-4471-B-BO/VEND-5120/1]
follows_recommendation: true
```